Halfway through scoping an agent that drafts supplier comparisons, a furniture importer named Tomas says he wants it limited to a few websites and wants to approve any command it runs. He expects both to be built today.

Anthropic's launch-your-agent skill for Claude Code, which builds agents on Claude Managed Agents, sorts these requests differently. Only two boundaries go into v0, the first launched version: the iteration bound (`max_iterations`) and behavioral never-dos written in the `system` prompt. Every other boundary concern counts as "hardening, not v0".

The requests are kept. Each one is recorded under Next directions, the plan for later versions in `NEXT-DIRECTIONS.md`, together with the exact mechanism. Tomas's entries would name the domain and network allowlists for the site limit and the `always_ask` permission policy for approvals, so he can apply them himself after the session.